Image search in Claude chats is powered by Bing, and the Microsoft Privacy Statement (https://www.microsoft.com/en-us/privacy/privacystatement) is the related privacy document. When web search is enabled on a supported model such as Opus 5 or Sonnet 5.5, Claude selects images from these results and shows them beside its text. Each displayed image includes a source link, which lets the user visit the original page for more details.